**Claude Desktop with the Claude apps gateway**

Claude Desktop can connect to the Claude apps gateway, the self-hosted service that sits in front of an organization's model provider, but support is opt-in. An administrator opts a gateway policy in by giving it a `desktop` key. The gateway server must also run Claude Code v2.1.203 or later. On the client side, `bootstrapUrl` in Claude Desktop's managed configuration is set to:

```
<listen.public_url>/user/bootstrap
```